**Development testing before a Claude Opus 5.6 cutover**

Testing in a development environment comes before the switch of production traffic in every Messages API migration to Claude Opus 5.6. It applies from all starting models: Claude Opus 5.5, Opus 5, Opus 4.8, Opus 4.7, Opus 4.6, Opus 4.5, Opus 4.1, and Claude Sonnet 5, 5.5 and 5.6. If you change only the model ID, requests that succeed on your current model can return a 400 error on Claude Opus 5.6.